# Troubleshooting: service account workspace access in the Claude Admin API

These entries cover service accounts (non-human organization members for automation) managed through `client.beta.organization` in the Python SDK, `anthropic>=1.1.0`. The `client` must use the `org:admin` OAuth credential, because these endpoints reject Admin API keys.

## `anthropic.NotFoundError` right after creating the account

The service account endpoints can lag behind creation, so a grant such as this one may return 404 although the account exists:

```python
client.beta.organization.service_accounts.workspaces.add(
    service_account.id,
    workspace_id=workspace.id,
    workspace_role="workspace_developer",
)
```

Catch `anthropic.NotFoundError`, wait and try again. The Claude Cookbook's defaults are six attempts with 5.0 seconds between them, re-raising the error if the last attempt fails:

```python
for attempt in range(6):
    try:
        grant = client.beta.organization.service_accounts.workspaces.add(
            service_account.id,
            workspace_id=workspace.id,
            workspace_role="workspace_developer",
        )
        break
    except anthropic.NotFoundError:
        if attempt == 5:
            raise
        time.sleep(5.0)
```

## The grant succeeded but is missing from the list

A role granted seconds ago can take a moment to show up when you list memberships. Wait briefly and list again:

```python
for m in client.beta.organization.service_accounts.workspaces.list(service_account.id):
    print(m.workspace_id, m.workspace_role, m.implicit)
```

Each entry reports the workspace, the role held there and whether the membership is implicit.

## The list shows a workspace that nobody granted

An entry with the role `workspace_user` and the `implicit` flag set is expected. Every service account in a Claude Console organization is implicitly a `workspace_user` in the default workspace, on top of any explicit roles. After one `workspace_developer` grant, the list therefore holds two rows: the implicit one for the default workspace and the explicit one for the team's workspace.